**Q: My nightly headless Claude Code job runs in accept edits mode and moves a few files around with `mv`. Do I need to change anything for 2.1.340?**

You do. Claude Code 2.1.340 changed accept edits mode so that it asks before every `mv` command. For headless, background and scheduled runs in that mode, the changelog says an allow rule is now needed, meaning a permission rule that approves the command ahead of time. The example rule it gives is:

```
Bash(mv *)
```

Since your job is headless and uses accept edits mode, add an allow rule like that one so its `mv` commands are permitted.